# Questions and answers about `/ship` and `/steward` messages

`/ship` is the Claude Code command that opens a pull request and keeps working on it from your session, in what is called a watch. `/steward` starts a watch on a pull request that's already open.

**How do the two commands talk to GitHub?**
They use `gh`, the GitHub CLI. When you see `GitHub CLI (gh) isn't installed` or `GitHub CLI (gh) isn't signed in`, install it, run `gh auth login` in your shell, and repeat the command.

**I signed in, and I get `gh couldn't tell me about a pull request here`. Where is the real error?**
Start with the words in parentheses, which say what failed. Running `gh pr view` in your shell shows the error from `gh`. A sign-in may not match your checkout: one cause is that none of its remotes is on a GitHub host that `gh` is signed in to. For GitHub Enterprise, run `gh auth login --hostname HOST`.

**What does `there is nothing here to open one for` mean?**
You have no uncommitted changes, and either every commit on the branch is already on the default branch or merging them would change nothing there. Check out the branch that holds your work, or make a change, then run `/ship` again with the same arguments.

**The Desktop app says `/ship` `didn't commit or push anything`. Why?**
That wording can appear in the Desktop app and in VS Code. Besides the causes that apply elsewhere, the causes there include sandboxing turned on and some hooks. For those two, commit on a branch other than the default branch, open the pull request yourself, and rerun `/ship` with the same arguments.